**Q: I want Claude Managed Agents sessions to execute on my own machines. Do I have to write the thing that picks up the work from scratch?**

No. In Claude Managed Agents, an environment of type `self_hosted` is served by prebuilt workers. A worker is the process on your host that claims work items from the environment's queue and handles the sessions they represent. You can run it as the `ant` CLI worker, through `ant beta:worker poll` and `ant beta:worker run`, or use the SDK helpers for Python, TypeScript or Go.

Managed Agents is still in beta, under the beta header `managed-agents-2026-04-01`. The beta is offered on two platforms: the Claude API and Claude Platform on AWS.